**Is archiving a Claude Managed Agents session a flag on the delete call? I can't find the argument in the Python SDK.**

You're looking on the wrong method: archiving has its own call. The Anthropic Python SDK puts `delete` and `archive` side by side in the beta `client.beta.sessions` namespace, and each takes the session's ID as `session_id`:

```python
import anthropic

client = anthropic.Anthropic()

# Delete a session
client.beta.sessions.delete(session_id="sesn_011CZxAbc123Def456")

# Archive a session
client.beta.sessions.archive(session_id="sesn_011CZxAbc123Def456")
```

The two lines are shown together for comparison, so call whichever one matches your intent. If your cleanup code supports both operations, branch on the method name, `sessions.delete` or `sessions.archive`, and pass the same kind of `sesn_...` ID to either.